An open-source terminal file manager, written in Rust, is getting a command that suggests folder names. Its maintainer had started sketching request structs by hand.

Anthropic's Rust SDK, the `anthropic` crate, already covers the Claude API call. The SDK is in beta. Two commands add it along with `tokio`:

```bash
cargo add anthropic
cargo add tokio --features macros,rt-multi-thread
```

```rust
use anthropic::{
    Client,
    types::messages::{MessageCreateParams, MessageParam, Model},
};

#[tokio::main]
async fn main() -> anthropic::Result<()> {
    let client = Client::from_env()?;
    let params = MessageCreateParams::builder()
        .model(Model::ClaudeOpus5_6)
        .max_tokens(1024)
        .messages([MessageParam::user("Suggest a folder name for trail maps.")])
        .build();
    let message = client.messages().create(params).await?;
    println!("{}", message.text());
    Ok(())
}
```

`Client::from_env()?` creates the client, and `MessageCreateParams::builder()` assembles a Messages API request for Claude Opus 5.6 with one user message. The call `client.messages().create(params)` is asynchronous, so it is awaited inside a `main` function marked `#[tokio::main]`. The reply is read with `message.text()`.